Hannah, a technical writer, packaged her team's editing know-how into a Claude Code plugin and thinks its description and organization could be better. She also has a second topic to add. Both jobs belong to the skill-development skill in Anthropic's plugin-dev toolkit, which is for creating new skills for plugins or improving existing skill quality. It is based on the skill-creator methodology, adapted for Claude Code plugins. Its trigger phrases are "create a skill", "add a skill to plugin", "write a new skill", "improve skill description" and "organize skill content". For examples, it points to plugin-dev's own skills as templates to study, so Hannah can open those and compare them with hers.